A product manager wants a figure from his team's New Relic data, but he has never learned to write New Relic queries, and the engineer who usually writes them is away. The New Relic connector for Claude gives him two ways to get at the data. NRQL is the query language that the connector runs against New Relic. Someone who knows it can run NRQL queries directly through Claude. Someone who does not can ask in plain language and let Claude turn the question into NRQL. The product manager takes the second route: he types his question as he would say it to a colleague, and Claude converts it to a query. His engineer, once back, can keep supplying exact NRQL through the same connector.